**What takes a workspace out of Enterprise Frontier Safeguards**

A workspace that no longer delivers Sealed Safety Data to your own Amazon S3 bucket is no longer on Enterprise Frontier Safeguards (EFS), the beta feature that it used with customer-owned storage. That exit comes at the start of retiring the bucket, when you remove the bucket from every workspace. Afterward, hold on to the bucket through its **Draining** status, and leave revoking Anthropic's access as the final action.